**Hooks as approval gates**

Hooks act as approval gates in the Deploy stage of the AI-native software development lifecycle (SDLC) described by Claude Academy's AI-native SDLC playbook. In that stage, governance is enforced as the AI acts. The traditional SDLC handles governance in review cycles, and often does so inconsistently. The playbook includes a Deploy play named "Hooks as approval gates," which has no prerequisites.